Proposal and marketing skills in Anthropic's Small Business plugin draw on a sense of where a business is positioned on price: premium, budget or mid-market. Claude is told to infer that category from the owner's website during onboarding and not to turn it into a guessed numeric figure. The field is called price positioning, and it appears in the extraction table of the smb-onboard skill's website-research reference.